# Worked example: testing a grant before agents depend on it

A team running self-hosted Claude Managed Agents has added a `wag` credential with scope `tickets:read` for `https://mcp.example.com/tickets`. This credential type belongs to workload authorization grants, a beta feature in which the server trades a signed JWT identifying the agent for an OAuth token. The validation endpoint for OAuth credentials is no help here: it cannot test a `wag` credential and responds with a `400` error. The team tests with real sessions, in this order.

1. **Allowed agent, this vault only.** They ask for an MCP tool and confirm the call if it waits. The session's events must include `agent.mcp_tool_result` with the tool's answer.
2. **No vault.** The same request must produce a `session.error` event showing `no credential is stored` for this MCP server's entry.
3. **Unknown agent.** They keep the entry and vault but use an agent that the authorization server doesn't know.
4. **Forbidden scope.** The allowed agent runs with a test vault whose credential adds only an existing scope that this agent can't have.
5. **Log check.** They search the servers' logs for the session IDs from tests 3 and 4.

| Session | `cause` | `answer` |
|---|---|---|
| Test 3 | `grant_refused` | `invalid_grant` |
| Test 4 | `grant_refused` | `invalid_scope` |

Suppose test 4 logs no refusal. It still passes, but only if the administrator confirms that the token was issued without the extra scope. Lacking that confirmation, the team treats it as a failure. They fix the cause, wait 5 minutes, and run the whole sequence again from test 1 in new sessions.